**Q: Just toggled "Allow API keys and sign-ins from any organization" and my Claude Code cloud session still rejects the key. Is it instant or not?**

It isn't instant. After you turn the setting on, wait about 15 minutes for it to take effect, then start a new Claude Code cloud session.

Turning it off has the same delay of about 15 minutes. Sessions that start or resume before then can keep using other organizations' keys until they stop.

The setting lives on your plan's **Capabilities** page and lets cloud sessions use any organization's keys. Turning it on isn't recommended, because everyone in your claude.ai organization loses the protection that blocks other organizations' credentials.